`revoked_connection_ids` is the field in which the Sign in with Claude (beta) revocation endpoint, `https://auth.claude.com/v1/oauth/revoke`, lists the app-to-account connection that ended:

```json
{
  "revoked_connection_ids": ["ocon_01HV9Z"]
}
```

An empty list means the request unlinked nothing. The connection might have ended already, or the token might not meet the sign-in revocation rules. When the link might still be active, unlink it in the Claude Console or have the user unlink on claude.ai.